Intake & Assessment, Subskill 1 of the Prior Authorization Review Skill in Anthropic's Claude for Healthcare plugin, relies on four outside lookups. Provider credentials are validated via the NPI MCP Connector. ICD-10 codes are validated in batch via the ICD-10 MCP Connector. CPT/HCPCS codes are validated via WebFetch to the CMS Fee Schedule, and coverage policies are searched via the CMS Coverage MCP Connector.